Outcome measurement through the real entry point is the preferred way to evaluate a Claude app. The entry point is the function, endpoint or script that takes user input and produces the output that matters. Each test case goes through that code, and the grader scores the real result. Stubbing tools, meaning replacing them with stand-ins, is a fallback for flows that cannot be run safely or reproducibly.